A developer at a podcast hosting startup filters her team's Claude transcripts before loading them into a review tool. Believing that recurring coding jobs never reach her feed, she wrote a check that flags any such conversation as a bug. Today it fired on a nightly job that tidies the audio player's code.

The check rests on a rule that is too strict. The Compliance API's remote session list, available to Claude Enterprise organizations, leaves out most runs of Claude Code cloud scheduled tasks, not all of them. It can return a run that belongs to a project in the new projects experience.

She should remove the alarm and accept these runs as valid results. The reverse assumption is also unsafe: seeing one project's run does not mean that the list covers the other Claude Code cloud scheduled tasks in the organization.